Claire built an allowlist for her deployment helper: if an incoming agent message names a known sender address, her TypeScript Agent SDK code trusts it. One day a message shows up whose sender is simply "unknown".

She is reading `from` on a `peer` origin, the provenance of a message sent by another Claude Code agent. It holds a teammate's name, a subagent's name or agent ID, or the sender address of a cross-session peer (another of her sessions). For a one-way cross-machine message the sender has no reply address, so `from` is `"unknown"`.

The allowlist has a deeper flaw. For a cross-session peer, `from` is sender-authored, and any same-user process can forge it. To identify the sender she should use `verifiedPeerPid` (Claude Code v2.1.216 or later), and treat a cross-session message lacking it as unverified. Even that value is provenance, not an authentication token.